Every morning, Omar found himself approving the same command again, even though he had chosen "don't ask again" the day before. The command had a token pasted into it.

Claude Code 2.1.323 explains this. Choosing "don't ask again" creates an allow rule, a saved permission for a command. Since that release, the rule lasts only for the current session and is not saved in two cases. One is when the rule looks like it holds a secret. The other is when it would be written to a `settings.local.json` file that git tracks.

Omar's rule fell under the first case because of the embedded token. A teammate whose repository tracks `settings.local.json` in git would meet the second case and see the same thing: the approval works until the session ends, and it is not saved.